Copying IDs out of terminal scrollback is getting old for a developer on a farmers' market stall-allocation app. His agent and its environment live as files in the repository, and he wants a shell snippet that starts a run and remembers its ID.

After `ant apply` from the Anthropic CLI syncs those files, `claude-lock.json` holds the IDs. Each key under `resources` is the file's path as the plan prints it.

```sh
AGENT_ID=$(jq -r '.resources["./agents/summarizer.md"].id' claude-lock.json)
ENV_ID=$(jq -r '.resources["./environments/cloud.yaml"].id' claude-lock.json)
SID=$(ant beta:sessions create --agent "$AGENT_ID" --environment-id "$ENV_ID" \
  --title "Saturday stalls" --transform id -r)
```

`ant beta:sessions create` starts a Claude Managed Agents session. `--agent` takes the agent ID, `--environment-id` the environment ID and `--title` a title. With `--transform id -r`, the output is only the session ID, ready for `SID`. The `beta:` prefix sets the right `anthropic-beta` header automatically.